Checking a single field is not enough to tell whether a safety classifier cut an agent's turn short in Claude Managed Agents. After a decline the turn stops and the session goes idle, and the marker may show up in the idle event's `stop_reason` or in its `stop_details`. An app should read both and look for the same type on each: `refusal`.